Mythos models on Claude Platform each have a Fable twin. Claude Mythos 5.2 matches Claude Fable 5.2 in capabilities, limits, per-token pricing and API behavior. Claude Mythos 5.1 matches Claude Fable 5.1 the same way, with one exception: the API enforces its history-editing check (the check on edits to earlier conversation turns) by default on the Claude API, Vertex and Foundry. Both Mythos releases are restricted to verified organizations. Access to Claude Mythos 5.2 comes through Anthropic's verification programs, such as the Cyber Verification Program.